# How to Build a scANVI Reference Model

The scvi-tools skill in the bio-research plugin (Anthropic's knowledge-work-plugins repository on GitHub) has a label transfer reference file about using scANVI to move cell type annotations from a reference atlas to query data. These are its steps for training a model on the atlas.

**1. Prepare the atlas.** Put raw counts in a layer named `counts`, taking them from `adata_ref.raw.X` when it exists and from `adata_ref.X` otherwise. Select 3000 highly variable genes with the `seurat_v3` flavor, passing a batch key only if a `batch` column is present, and keep only those genes.

```python
import scvi
import scanpy as sc

adata_ref = sc.read_h5ad("reference_atlas.h5ad")
adata_ref.layers["counts"] = adata_ref.raw.X.copy() if adata_ref.raw else adata_ref.X.copy()

sc.pp.highly_variable_genes(
    adata_ref,
    n_top_genes=3000,
    flavor="seurat_v3",
    batch_key="batch" if "batch" in adata_ref.obs else None,
    layer="counts"
)
adata_ref = adata_ref[:, adata_ref.var["highly_variable"]].copy()
```

**2. Train scVI without labels.** An unlabeled scVI model comes first, built with `n_latent=30` and trained for up to 200 epochs.

```python
scvi.model.SCVI.setup_anndata(
    adata_ref,
    layer="counts",
    batch_key="batch"
)

scvi_ref = scvi.model.SCVI(adata_ref, n_latent=30)
scvi_ref.train(max_epochs=200)
```

**3. Initialize scANVI from scVI, train it and save it.** The labels come from the `cell_type` column, and `"Unknown"` is the unlabeled category. Training runs for at most 50 epochs, after which the model is saved for later use.

```python
scanvi_ref = scvi.model.SCANVI.from_scvi_model(
    scvi_ref,
    labels_key="cell_type",
    unlabeled_category="Unknown"
)
scanvi_ref.train(max_epochs=50)
scanvi_ref.save("scanvi_reference_model/")
```